An automation that manages plugin access group by group in Claude Enterprise draws on two sets of endpoints. The Plugins API sets the installation setting with `POST /v1/organizations/plugins/{plugin_id}/installation_settings/{target}`, which controls who can use an organization-owned plugin. The identifier for each group has a different origin: the user management group endpoints supply it, in the form of an ID that begins with `rbac_group_`.